Protection and clarity for users, at the highest level, were the two aims Anthropic named for reviewing its policies and terms. It gave this rationale when introducing the changes to its Consumer Terms of Service that took effect on April 15, 2024. The statement appears in the Anthropic Privacy Center support article called "Terms of Service Updates".